# Reading the Opus family by its `thinking` rules

Seven Claude Opus models fall into five groups according to how they treat the `thinking` field of a Messages API request. In the table, "adaptive" means that Claude determines whether and how much to think, and "extended" means thinking against a token budget.

| Model | Field omitted | `"adaptive"` | `"enabled"` | `"disabled"` |
| --- | --- | --- | --- | --- |
| Opus 4.5 | Off | 400 error | Extended | Off |
| Opus 4.6 | Off | Adaptive | Extended, deprecated | Off |
| Opus 4.7, Opus 4.8 | Off | Adaptive | 400 error | Off |
| Opus 5 | Adaptive | Adaptive | 400 error | Off, at `high` effort or lower |
| Opus 5.5, Opus 5.6 | Adaptive | Adaptive | 400 error | 400 error |

Claude Opus 4.5 has a single route to thinking: type `"enabled"` together with `budget_tokens`, which that type requires.

Claude Opus 4.6 is the overlap, where either mode works. Since `"enabled"` is deprecated, `"adaptive"` is the right pick there.

Claude Opus 4.7 and Opus 4.8 dropped the budget mode but kept thinking opt-in. They think only when the request includes this:

```json
{"thinking": {"type": "adaptive"}}
```

Claude Opus 5 thinks adaptively unless told otherwise. Turning thinking off depends on effort, the `output_config.effort` setting for how much work goes into the response. `"disabled"` succeeds at `low`, `medium`, and `high`, and it returns a 400 error at `xhigh` or `max`.

On Claude Opus 5.5 and Opus 5.6, adaptive thinking is the sole mode. The remaining type, `"between_tools"`, is exclusive to Claude Sonnet 5.5, so every Opus model listed answers it with a 400 error.